During his first week on an engineering team, a junior developer notices that most of the repository is not about the model at all. There is a loop that keeps calling it, a set of tools, code that decides what goes into each prompt, and checks that block certain actions. He asks what all of this is called.

Anthropic's April 2026 article "Agent Harness Design: 3 Patterns for Harnessing Claude's Intelligence" calls it an agent harness. Its definition is "the software scaffolding around a model: the loop, tools, context management, and guardrails that turn raw intelligence into a working agent."

The article also names the work of maintaining it. Agent harness design is the practice of deciding what belongs in that scaffolding and, as models improve, what can be taken out. For the developer, that means removing code counts as design work just as adding it does.